The dashboard for a data-pipeline repair agent has a panel showing which tools the agent called and what came back. Its developer fetches the whole history of each session, then discards messages and status changes with an `if` statement.

That client-side sorting is unnecessary in Claude Managed Agents, which is in beta. The call that lists a session's past events accepts a `types` filter and returns only the event types you name. With the Python SDK:

```python
events = client.beta.sessions.events.list(
    session.id,
    types=["agent.tool_use", "agent.tool_result"],
)
for event in events.data:
    print(f"[{event.type}] {event.processed_at}")
```

Here `agent.tool_use` and `agent.tool_result` cover the tool calls and their results. The type strings follow a `{domain}.{action}` naming convention, and the filter takes a list, so one request can ask for several types. Leaving out `types` retrieves the full event history.